**Claude's computer: the mechanism behind file creation**

Claude's file creation feature, announced by Anthropic on September 9, 2025, rests on one mechanism. Anthropic gave Claude access to a private computer environment, a place where Claude can write code and run programs. Those programs produce the files and analyses that a user asks for. The output is an actual file made to the user's instructions, and the work can begin in any of three ways: from uploaded data, from information that Claude researches, or from scratch.

Anthropic presented this environment as a change in Claude's role, saying that it "transforms Claude from an advisor into an active collaborator." The announcement divided the labor in two. The user brings the context and the strategy, and Claude handles the technical implementation behind the scenes. Anthropic described the direction it was heading as making sophisticated multi-step work accessible through conversation.

The company also made a claim about effort. Some projects normally require programming expertise, statistical knowledge and hours of work, and Anthropic said that file creation turns such projects into minutes of conversation. It named three uses of this kind: a customer segmentation analysis, sales forecasting and budget tracking. In each, according to Anthropic, Claude takes on the technical work and produces the files that are needed.